**Questions and answers: checking the health of a Claude Code setup**

*Claude Code warns at launch that prompt caching is disabled. Where does that come from?*
Version 2.1.108 (April 14, 2026) added the warning. It appeared when environment variables matching `DISABLE_PROMPT_CACHING*` had switched caching off, so the names to look for begin with that prefix.

*Another startup warning says that skill descriptions are truncated. What is the limit?*
That warning dates from version 2.1.105 (April 13, 2026). The same release lifted the listing cap for a skill's description to 1,536 characters, up from 250. Shortening a description to fit the cap keeps all of it in the listing.

*Which command reports problems with my setup?*
Run `/doctor`. Version 2.1.105 gave its layout status icons.

*Do I have to fix what `/doctor` finds by hand?*
No. In 2.1.105, pressing `f` on the `/doctor` screen had Claude fix the reported issues.

*I misspelled a hook event name in `settings.json`. Are my other settings lost?*
That depends on the version. Before 2.1.101 (April 10, 2026), an unrecognized hook event name led Claude Code to ignore the whole file. Version 2.1.101 improved settings resilience so that the file was no longer discarded for that reason.

*How do I know whether I have these changes?*
Run `claude --version` and compare the result with the version numbers above.